Suppose an integrator has healthcare data to convert to FHIR format, or a healthcare software developer needs a FHIR-compliant REST API or clinical data validation, and neither wants to write the code from scratch. These are the people and tasks that one Claude Code agent skill was designed for. It is called the FHIR Developer agent skill, and it gives Claude Code specialized knowledge of the HL7 FHIR R4 healthcare data exchange standard.